**Permitting a host broke something that worked**

At a sensor hardware company, Claude had been sending `POST` requests to a test service from the firmware channel. A developer then added a rule permitting that host, just to make the access explicit. The `POST` requests started failing.

This is a known effect of an allow entry, the Claude Tag domain entry that lets requests through to named hosts. If the environment (the sandbox Claude works in) already allows the host, an allow entry can take access away, for example by refusing `POST` requests or breaking client certificates. The default covers only `GET`, `HEAD`, and `OPTIONS` on port 443.

To keep a method or port working, list it in the match fields. With the Claude Tag API (beta, Claude Enterprise organizations only) in Python:

```python
client = anthropic.Anthropic()

domain = client.beta.organization.claude_tag.bundles.domains.update(
    "apr_01Tk7mWb4XcQ9dF2yLs8Vn3e",
    bundle_id="capp_011CZkZjLP1cWxj5EtMmdgbq",
    match={"methods": ["GET", "HEAD", "OPTIONS", "POST"]},
)
```